Three developers of a board-game rules explainer are split over a borderline case. A strong Claude tier might be too costly for their app, or might not, and the projections don't settle it. They also know that a hallway decision will be forgotten by next month.

The cost-plausibility screen in an eval-driven Claude API cost search resolves the tie. The screen decides which model tiers enter the grid of tiers and effort levels, and it is one-sided by design: when in doubt, the tier stays in. Including a tier wrongly is cheap, since the first probe is its lowest-cost cell. Excluding one wrongly is a silent error.

Whatever the outcome, the team records the screen's verdict and its basis in the pre-registration, the plan written before round 1 that also fixes the quality floor.